**`sandboxes.agents.x-k8s.io` and the three extension CRDs**

`sandboxes.agents.x-k8s.io` is one of four custom resource definitions (CRDs) to inspect before migrating self-hosted Claude Managed Agents sandboxes on Google Kubernetes Engine (GKE). The other three are `sandboxclaims`, `sandboxtemplates` and `sandboxwarmpools`, and their full names end in `.extensions.agents.x-k8s.io`. Print the stored versions of each:

```bash
kubectl get crd sandboxes.agents.x-k8s.io -o jsonpath='{.status.storedVersions}'
kubectl get crd sandboxclaims.extensions.agents.x-k8s.io -o jsonpath='{.status.storedVersions}'
kubectl get crd sandboxtemplates.extensions.agents.x-k8s.io -o jsonpath='{.status.storedVersions}'
kubectl get crd sandboxwarmpools.extensions.agents.x-k8s.io -o jsonpath='{.status.storedVersions}'
```

Any `v1alpha1` in the output means a migration to the Agent Sandbox `v1beta1` API is required.